A logistics developer, Mateo, has a tool that downloads shipment data from a slow partner server. When a dispatcher cancels the job, the download still runs to completion, although Mateo gave the Anthropic TypeScript SDK's beta tool runner an `AbortSignal`.

His tool ignores the signal. The tool runner delivers it to each tool's `run` method on the second argument, the `BetaToolRunContext`, and the tool can use it in two ways:

```ts
betaZodTool({
  name: 'fetch_shipments',
  inputSchema: z.object({ query: z.string() }),
  description: 'Download shipment data',
  run: async (input, context) => {
    context?.signal?.throwIfAborted();
    const result = await fetch(url, { signal: context?.signal });
    return result.text();
  },
});
```

The first line covers early cancellation: `throwIfAborted()` throws an `AbortError` if the run had been cancelled before `run()` was called. Forwarding the signal to `fetch`, or to another downstream operation, covers the case Mateo hit, because it lets work be cancelled mid-flight.